Priya is building an IDE plugin that talks to a Model Context Protocol (MCP) server. One panel refreshes when the server's tool list changes, and another watches a single file. She wants to close either panel without disturbing the other.

SEP-2575 ("Make MCP Stateless"), a Final Standards Track proposal created 2025-06-18, lets a client hold several `subscriptions/listen` subscriptions at once. Each is a long-lived channel for server notifications. Priya sends two `SubscriptionsListenRequest` messages with different `notifications` params:

```json
{ "toolsListChanged": true }
```

```json
{ "resourceSubscriptions": ["<resource URI>"] }
```

Each subscription is identified by the JSON-RPC request ID of the request that opened it, so her plugin stores one ID per panel. Running multiple subscriptions is optional (a MAY). The proposal is kept as a historical record, and the current MCP specification holds the authoritative requirements.